Suppose two product descriptions need rewriting and both prompts should go to Claude together through the Message Batches API. With the Anthropic C# SDK, each prompt becomes one entry in a list, the list is assigned to `Requests` on a `BatchCreateParams` object, and that object goes to the awaited method `client.Messages.Batches.Create`.

```csharp
var batch = await client.Messages.Batches.Create(new BatchCreateParams
{
    Requests =
    [
        new() { CustomID = "lamp", Params = new() { Model = "claude-opus-5-6", MaxTokens = 1024,
            Messages = [new UserMessageParam { Content = "Rewrite: a desk lamp." }] } },
        new() { CustomID = "chair", Params = new() { Model = "claude-opus-5-6", MaxTokens = 1024,
            Messages = [new UserMessageParam { Content = "Rewrite: an oak chair." }] } },
    ],
});
```